**Telling two signed-in users apart**

*Our iPad app has accounts, and several people share one device. Will the App Attest token tell Claude which account sent a prompt?*

It won't. App Attest is Apple's service for proving that an installation is an authentic build of a registered app, so what it establishes is the app's identity. The access tokens Anthropic issues after that check hold no end-user identity, and nothing in them distinguishes one person from another.

If you use `.appAttest` with Claude for Foundation Models (the Swift package, in beta for the OS 27 betas), build anything that depends on the person into your own app. Deciding which signed-in account may open the Claude feature, for example, is logic your code has to supply.